Four regional newspapers license the same PHP crossword-clue generator. One is happy to call Anthropic directly, and the other three want the traffic to run through AWS, Google Cloud and Azure respectively. The developer expects to hand-write HTTP code for each.

Anthropic's official PHP SDK already has a client class for every one of these routes:

| Route to Claude | Client class |
|---|---|
| Claude API | `Anthropic\Client` |
| Amazon Bedrock | `Anthropic\Bedrock\MantleClient` |
| Google Vertex AI | `Vertex\Client` |
| Microsoft Foundry | `Foundry\Client` |

The first two are created with `new`. The Vertex AI and Foundry clients have private constructors and come from `fromEnvironment()`. The four are not identical in features: through at least SDK 1.22.0, `MantleClient` and `Foundry\Client` have no `->beta` and don't take `StructuredOutputModel` classes, the SDK's structured output helpers.